`node "$B" .claude/hillclimb/<flow>/` is the command that builds an eval report with the claude-api skill. `$B` points at one of two Node scripts in `shared/evals/report` under the skill's base directory, and the argument is the eval's flow directory.

```bash
R="<base directory>/shared/evals/report"
B="$R/build-report.mjs"; [ -f "$B" ] || B="$R/build-report-lite.mjs"
node "$B" .claude/hillclimb/<flow>/
```

`build-report.mjs` produces the full viewer. When that file is missing, the `[ -f "$B" ]` test fails and `B` switches to `build-report-lite.mjs`, which produces the lite report.